**ErrorTypes (Zoom Video SDK for Web)**

`ErrorTypes` is a TypeScript union of seven string values in the Zoom Video SDK for Web, shown in the API reference of the partner-built Zoom plugin. The values cover a duplicated operation, an unavailable service, a timeout, missing host or manager rights, not being in a meeting, wrong parameters and a locked property.

```typescript
type ErrorTypes = 
 | 'INVALID_OPERATION'      // Duplicated operation
 | 'INTERNAL_ERROR'         // Service unavailable
 | 'OPERATION_TIMEOUT'      // Timed out
 | 'INSUFFICIENT_PRIVILEGES' // Need host/manager
 | 'IMPROPER_MEETING_STATE' // Not in meeting
 | 'INVALID_PARAMETERS'     // Wrong params
 | 'OPERATION_LOCKED';      // Property locked
```